The `cold-start-interview` skill belongs to the law-student plugin in Anthropic's GitHub repository anthropics/claude-for-legal. It tells Claude to open the setup interview with a preamble of 3-4 short lines and nothing more. The preamble begins with the audience, "`law-student` is for law students studying for class or the bar," and then gives users working in another area a different command to run:

```
/legal-builder-hub:related-skills-surfacer
```